**Q: I assumed `/teaser` in Anthropic's Investment Banking Plugin puts the company's name on the page and lists likely acquirers. Is that correct?**

Neither part is correct. In the Investment Banking Plugin from the anthropics/financial-services repository, `/teaser [company]` produces an anonymous one-page company teaser. You pass the company as the argument, but the teaser itself is anonymous.

Potential buyers are handled by a separate command, `/buyer-list [company]`. It builds the buyer universe for a company, covering both strategic and financial buyers.

```
/teaser [company]
/buyer-list [company]
```

If you need both an anonymous one-pager and a set of strategic and financial buyers for the same company, these are the two commands to run.